**Is ZDR the only data handling status for citations?**

*Just curious while reading up on Claude's citations: I saw zero data retention mentioned. Is there a HIPAA status as well, or does the feature lack one?*

It has one. Citations, the Claude feature that returns the exact document passages behind each claim, are eligible for HIPAA readiness. The applicable endpoint is `/v1/messages`, which belongs to the Messages API, the API through which citations are used. The two data handling statuses are worded differently. HIPAA is listed as Eligible, while zero data retention (ZDR) is listed as Eligible with the note that restrictions apply to Covered Models. Both statuses name the same applicable endpoint, `/v1/messages`.